"Continue working systematically until you have completed this task" is the last line of a sample prompt that encourages Claude to use its context completely on a very long task:

```text
This is a very long task, so it may be beneficial to plan out your work clearly. It's
encouraged to spend your entire output context working on the task - just make sure you
don't run out of context with significant uncommitted work. Continue working
systematically until you have completed this task.
```

Prompts for such work should also explicitly ask Claude to keep track of progress, focus on incremental work, and efficiently complete components before moving on.